Meeting only one of two conditions still leaves room for a refusal. An organization might have the Compliance API on but lack Anthropic's approval for Access Transparency (the audit record of human access by Anthropic employees), or hold the approval while the Compliance API is off. In either state, Anthropic can decline the request, so both belong in place beforehand. The request in question is attaching a customer-managed encryption key, or CMEK.